**Q: A coworker mentioned "Polly" in connection with Claude. What is it?**

Polly is a plugin listed in the Claude marketplace, at claude.com/marketplace/plugins/polly. Its listing describes it as bringing team engagement and participation workflows directly into Claude. In practice, that means the activities a group uses to gather input from its members, such as polls, surveys, standups and Q&A, can be created from within Claude. The listing's one-line summary reads: "Create polls, surveys, standups, Q&A, and more without leaving Claude". The listing page also has an "Add to Claude" link.